**Q: A tool call in my Managed Agents session is waiting for approval. What do I send back from PHP, and which ID does it want?**

Send a tool confirmation event through the same beta `events->send()` method that carries user messages. The PHP SDK has a typed class for it, `ManagedAgentsUserToolConfirmationEventParams`, in the namespace `Anthropic\Beta\Sessions\Events`. Set `result` to `'allow'` or `'deny'`. Set `toolUseID` to the ID of the paused tool-use event, meaning the `agent.tool_use` or `agent.mcp_tool_use` event whose `evaluatedPermission` is `ask`.

```php
use Anthropic\Beta\Sessions\Events\ManagedAgentsUserToolConfirmationEventParams;

// $event is the paused tool-use event
$client->beta->sessions->events->send(
    $session->id,
    events: [
        ManagedAgentsUserToolConfirmationEventParams::with(
            result: 'deny',
            toolUseID: $event->id,
        ),
    ],
);
```

The session ID remains the first argument to `send()`. Calling `::with()` in this form needs PHP SDK 1.0.0 or later.